At a bicycle repair company, Amara is testing a new help chat. The server's logs show that Claude wrote a good answer about adjusting brakes, yet the chat window in her browser stays empty. Her code stops as soon as the answer reaches the server.

One step is missing. In a typical chat application using Claude on AWS Bedrock (Amazon Bedrock), the application's server makes the request, and AWS Bedrock sends back an assistant message, which is the message containing the model's generated response. The server then forwards this response to the user's browser, where it appears in the chat interface.

Amara adds that last step. After her server receives the assistant message from AWS Bedrock, it passes the generated text back to the browser that submitted the question, so the brake advice shows up as the AI's reply.